**When signing in again fixes a Claude Desktop SSH login**

Some refused SSH logins in Claude Desktop call for changing the connection's host or key settings, while others call only for another sign-in. The wording tells you which kind you have. Signing in again is the step for two messages, both of which report that the remote machine turned down the login: `Sign in to <host> again`, shown with the machine's name in place of `<host>`, and `Password or code not accepted`. A refusal that continues afterward goes to the machine's administrator.